**The summary-generation step in the Claude Cookbook RAG guide**

Summary generation is the first part of summary indexing, the technique in the Claude Cookbook retrieval augmented generation (RAG) guide (July 2, 2024) that embeds a summary with each chunk. It has three stages: load the original document chunks, have Claude write a 2-3 sentence summary for each one, and store the original content together with the summary in a new JSON file, `data/anthropic_summary_indexed_docs.json`. The Python call that runs it is:

```python
generate_summaries('data/anthropic_docs.json', 'data/anthropic_summary_indexed_docs.json')
```